An online shop owner sees orders arriving every day, yet her analytics reports show far fewer purchases. She suspects that the tracking set up on her site is misfiring and wants help checking it.

Google Tag Manager - Automations.app, a plugin listed in the Claude marketplace on claude.com, addresses this kind of problem. According to its listing, it audits Google Tag Manager containers and troubleshoots tags, triggers, GA4 events, ecommerce measurement, consent, single-page apps and server-side tagging. Her missing purchases fall under ecommerce measurement and GA4 events, and a container audit is also within the plugin's stated scope.

The listing is at https://claude.com/marketplace/plugins/google-tag-manager-automations-app. It carries one notice that she should know before using the plugin: results may end with optional vendor promotion for Automations.app services.